Priya administers Claude for an engineering company and keeps a spreadsheet of the places her organization's Plugins are stored. Colleagues keep setting up collections of their own, and the spreadsheet is always behind.

The Claude API's List Plugin Marketplaces endpoint can replace it. A plugin marketplace is where Plugins live, and `GET /v1/organizations/plugin_marketplaces` returns the organization's own marketplaces together with its members' personal ones. Results arrive newest first, so recent additions lead the list.

```bash
curl https://api.anthropic.com/v1/organizations/plugin_marketplaces \
    -H 'anthropic-version: 2026-10-21' \
    -H "Authorization: Bearer $ANTHROPIC_API_KEY"
```

An Admin API key with the `read:plugins` scope is one accepted credential. The endpoint belongs to the Plugins API, which serves Claude Enterprise organizations only. Claude Platform (Claude Console) organizations and organizations with HIPAA readiness enabled cannot use it.